**Q: Can we automate tearing down our MCP tunnel stack when an intrusion alert fires?** We use MCP tunnels in Claude Enterprise and want a webhook that shuts everything off with no human involved.

**A:** Not as the first action, because the shutdown has a required order. An Owner (Owner or Primary Owner) archives the tunnel, and only then does the engineer stop the tunnel stack, the components you run in your cluster or host. If your legitimate stack goes offline while the tunnel is still live, an attacker's tunnel client could be the only client connected to it. Once the Owner confirms that the tunnel is archived, stop the stack immediately. The stop commands cut open calls.